# Code review: updating a team's Claude Code notes for 2.1.288

A pull request revises a team's notes after upgrading to Claude Code 2.1.288 (October 2, 2026). The draft reads:

```
1. claude project purge
2. /code-review --max-findings all   (one-off, affects this run only)
3. ANTHROPIC_DEFAULT_SONNET_MODEL names Claude Sonnet 5.5, so auto mode checks use it
4. Cloud images without the GitHub CLI have no gh api
```

**Line 1.** The release renamed this command to `claude purge`. The old name still works but prints a notice, so update it.

**Line 2.** The comment is wrong. Version 2.1.288 added `--max-findings <n>|all` to report more or fewer findings than the usual limit, and the choice is reused on later reviews. Add the reset command:

```
/code-review --max-findings all
/code-review --max-findings default
```

**Line 3.** Please correct this. Auto mode has a client-side classifier, and 2.1.288 changed it to ignore an `ANTHROPIC_DEFAULT_SONNET_MODEL` pin that names Claude Sonnet 5.5 or Opus 5.5. With our pin, the classifier uses Claude Sonnet 5.

**Line 4.** This is out of date. The release added a built-in `gh api` to cloud sessions whose image lacks the GitHub CLI. Since we also use self-hosted runners, mention what changed there in the same release: a refused gh command prints the equivalent `gh api` call, and `--paginate` follows every page of a repository's lists.

Requesting changes on all four lines.